**A shell command changed a protected memory file, and the store stayed intact**

An agent in a self-hosted Claude Managed Agents (beta) sandbox can run a `bash` command that rewrites a protected memory file, and nothing blocks it locally. The edit goes no further: the worker sends no uploads for that store, and the next remote change replaces the altered file. Using `write` or `edit` there would have been refused, and a direct write to the memory-store endpoints with the per-session `secret` would have been rejected. All of this comes from attaching the store with `access: "read_only"`.